An hour without a turn is enough for the prompt cache to expire on a Claude Code subscription. Once the cached conversation is gone, writing a summary of it costs much more than it would have while the cache was live. A user who is about to step away from the keyboard should therefore summarize first, according to Lydia Hallie's "Maximizing the value of your Claude Code sessions" (August 14, 2026). The command that does this is `/compact`.